**Which advisor IDs are most likely to break on an executor change?**

*Auditing old configs before we swap request models across services. Which advisor values should I grep for first?*

Start with the 4.6 models, which have the fewest valid pairings in the Claude API advisor tool (beta).

| Advisor (tool `model`) | Executors (request `model`) that accept it |
|---|---|
| `claude-opus-4-6` | `claude-haiku-4-5`, `claude-sonnet-4-6`, `claude-opus-4-6` |
| `claude-sonnet-4-6` | `claude-haiku-4-5`, `claude-sonnet-4-6` |

Any service that moves to an executor outside those rows gets `400 invalid_request_error` until its advisor changes too. A `claude-sonnet-4-6` advisor fails even under a `claude-opus-4-6` executor, and a `claude-opus-4-6` advisor fails under `claude-sonnet-5` or `claude-haiku-5-5`.